The MCP Server Evaluation Guide is a reference file in Anthropic's anthropics/skills GitHub repository, located at `skills/mcp-builder/reference/evaluation.md`. It belongs to the mcp-builder skill and explains how to create comprehensive evaluations for MCP servers, the servers whose tools a large language model (LLM) calls. An evaluation, in the guide's sense, tests whether LLMs can effectively use a given MCP server to answer realistic, complex questions while relying only on the tools that the server provides.